**Q: Does Anthropic publish a SOC 2 report or ISO cert relevant to Claude Code? Where do I look?**

Go to the Anthropic Trust Center at https://trust.anthropic.com. Claude Code is developed according to Anthropic's comprehensive security program, and the Trust Center is where you can learn more about that program and access its resources. Those resources include the SOC 2 Type 2 report and the ISO 27001 certificate, among others. The product's own safeguards are a separate layer that you and your organization configure in Claude Code: permission modes that set what Claude can do without asking, and sandboxing through `/sandbox`.